**Q: I've typed my request and the action has started. What happens between then and the result?**

Claude Code Action begins with context gathering: it analyzes the pull request (PR) or issue, its comments and the code changes. Next comes the response, where Claude either answers the question or implements the changes. Branch management then depends on the author. According to the documentation's description of how the action works, it creates new PRs for human authors and pushes directly for Claude's own PRs. Throughout the run, the action posts updates at every step to keep you informed, so you can follow its progress on GitHub.